**One spare week, and I want better routing out of our Claude ticket classifier. Are the category definitions worth that week? They strike me as paperwork.**

They are worth it, because they determine how well the router works. Claude's ability to route support tickets effectively within your system is directly proportional to how well-defined that system's categories are. Sharper definitions therefore bring better routing, and loose ones hold it back. What you need is a well-defined list of user intent categories, the labels that describe what a customer is asking for, such as "technical issue" or "account management." Such a list is crucial for accurate classification with Claude.